**Steadier output that ends at a marker**

Gabriel's quiz server gets questions from the connected app's model. He wants less random wording and wants generation to end at the word `END`, which he currently trims with a regular expression.

Model Context Protocol (MCP) Sampling, the feature for requesting completions through a client, offers three tuning parameters besides the required `maxTokens`. Higher `temperature` values give more randomness and lower values more stable output, with a valid range that depends on the model provider. `stopSequences` is an array of sequences that stop generation. `metadata` carries additional provider-specific parameters.

```json
{ "maxTokens": 200, "temperature": 0.2, "stopSequences": ["END"] }
```

The client may modify or ignore all three, for example when its model lacks support for them, so Gabriel keeps his trimming code. Sampling is deprecated as of protocol version `2026-07-28`; existing implementations should migrate to provider APIs, and new ones should not adopt it.